**`/reload-plugins` warned me and skipped the reload**

*Question:* I ran `/reload-plugins` in Claude Code to pick up plugin changes, and it gave a warning about the cache instead of reloading. Why?

*Answer:* Normally `/reload-plugins` reloads every active plugin so that pending changes apply without a restart. It reports a count for each reloaded component and flags any load errors.

You hit the exception. When a reload would change which MCP tools are loaded and so invalidate the prompt cache, the command warns you and skips. To go ahead anyway, add the flag:

```
/reload-plugins --force
```

In the Agent SDK, non-interactive mode (`-p`), and the desktop app (v2.1.260 or later), the command doesn't apply plugin MCP server changes.